**Two summarizing harnesses, two different fixes**

One agent condenses its history and continues from the summary alone. Another condenses the older part and still sends some turns word for word behind it. Both rewrite messages already sent to Claude Fable 5.2, whose preserved thinking binds each `thinking` block to the messages before it, yet they do not share a fix recipe. Before changing a Claude API harness that summarizes, establish whether any turns are replayed verbatim after the summary.